An energy utility's Go service picks Claude Managed Agents (beta) agents by scanning the result of `client.Beta.Agents.List`. It worked for months. As the number of agents grew, some lookups began to report "not found" for agents that certainly exist.

The service has been reading a single page. In Anthropic SDKs other than Python and TypeScript, Go included, iterating the plain result of a list call yields one page only. Every SDK does have an auto-paginating iterator that follows `next_page`, the response cursor for the following page, but these SDKs expose it through a separate method. Python and TypeScript are the two in which iterating the list result directly crosses pages.

The fix is to switch to the Go SDK's separate auto-paginating method, or to pass each `next_page` value back as the `page` parameter until it is `null`. The iterator moves forward only.